`k12-lesson-plan-creation`, a skill in Anthropic's anthropics/k12-teacher-skills repository, carries a 2026 copyright held by two parties: Anthropic, PBC and Learning Commons. It is licensed under Apache-2.0. The skill's SKILL.md front matter records this in its license field:

```yaml
license: "Copyright 2026 Anthropic, PBC · Copyright 2026 Learning Commons · SPDX-License-Identifier: Apache-2.0. Complete terms in LICENSE and NOTICE."
```